To look up how a session is driven, how a Swift type is marked for structured output, how a conversation's transcript is read, or how an on-device tool is declared, a developer using Claude for Foundation Models (beta) turns to Apple. The matching names are `LanguageModelSession`, `@Generable`, `Transcript` and `Tool`. Each is part of the Foundation Models framework surface, which Apple documents at https://developer.apple.com/documentation/foundationmodels.